**I verified our domain in Claude Enterprise, so employees' personal Claude accounts on our company email are part of our organization now, right?**

Not from verification alone. Moving those accounts is the job of domain claiming, which is a separate and optional step. When you turn claiming on, the personal accounts on your verified domain move into your Claude Enterprise organization.

Claiming has three prerequisites:

- Restricted organization creation is turned on.
- Single sign-on (SSO) is enforced.
- Users are provisioned through SCIM (automatic sync from your identity provider) or Just-in-Time (JIT) provisioning (users created at first SSO login).

Decide carefully before enabling it, because claiming a domain cannot be reversed.